Amara joined an events company last week and found a Claude login waiting for her. She would like to use it for drafting supplier emails and planning seating charts, but she has no idea what her workplace permits, and searching the web for general rules has not helped.

The people to ask are inside her company. Her login belongs to a Claude for Work account, the kind that a commercial customer creates on the Team or Enterprise plan. With Claude for Work, the customer organization maintains control over its Users' data, while Anthropic only processes that data to provide the service on the customer's behalf, according to their agreement. Users should therefore consult their organization's administrators regarding Claude usage policies. Amara's next step is to find out who administers the company's Claude account and ask them which uses are acceptable.